# Planning Conversation: "Can We Just Switch to a Cheaper Model?"

Two engineers are looking at the Claude API bill for a coding agent whose tasks have been getting longer.

**Ines:** Spend jumped far more than the task length did. The quickest fix is a cheaper model or lower effort.

**Tomas:** The jump has a structural cause. Each turn resends the whole conversation, so cost climbs with roughly the square of the number of turns. A task twice as long costs about four times as much. Changing the model leaves that curve in place.

**Ines:** It would still lower the bill.

**Tomas:** It might lower the price per token, but we care about cost per completed task. A cheaper model that fails still bills its tokens, and then we pay for the retry. Model choice is a tradeoff lever, like budgets, effort and multi-model architectures. Those give up accuracy to save money, which is why they come last.

**Ines:** What comes before them?

**Tomas:** The free wins, meaning changes that reduce what we pay without reducing output quality. Prompt caching is the first of them, and once it is working we never turn it off. Input hygiene, loop hygiene, output hygiene and batch processing belong to the same group.

**Ines:** Suppose we do all that and finance still wants more.

**Tomas:** Then we test the model or effort change against our eval, write down how much quality it costs, and take that number to the product owner. It goes in only if they accept it explicitly. What we cannot do is change the setting quietly and let accuracy drop without anyone having agreed to it.